Months after setting up Claude's access for an internal project channel in Slack, an operations administrator named Kwame learns that the channel will be shared with a consulting firm. He asks whether the access he attached to the channel will drop away once the outsiders join.

It will not. Sharing the channel with another organization makes it a Slack Connect channel, and in Claude Tag, access bundles attached to a channel keep applying once it becomes one. Anthropic's Claude changelog stated this on October 14, 2026, in the beta announcement of Claude Tag support for Slack Connect channels. The bundles Kwame attached therefore remain in effect after the change. Whether Claude answers in the shared channel is a separate matter: that is off by default until an Owner or a Claude Tag admin allows it.